**Code review: a Managed Agents refusal check that reads only one field**

*Context:* The pull request adds refusal handling to a service that follows the events of a Managed Agents session on the Claude API. A refusal here means a turn that a safety classifier stopped for a possible policy violation. Streaming refusals are in beta for Managed Agents.

*What the change does:* When a `session.status_idle` event arrives, the handler compares `stop_reason.type` with `"refusal"`. Any other value marks the turn as successful.

**Comment 1, approved:** The handler listens for the correct event. A refused turn ends and the session goes idle, so `session.status_idle` is the place to look.

**Comment 2, blocking:** The comparison misses some refusals. On a refused turn, `stop_reason.type` can be `"end_turn"`, and the handler would record that turn as a success. Please read `stop_details.type` as well, and treat the turn as refused when either field equals `"refusal"`.

**Comment 3, blocking:** The author's reply proposes switching to `stop_details` alone. That swaps one gap for another. `stop_details` is `null` on every turn that wasn't refused, but a refused turn can also carry `null` there, so a `null` value doesn't establish that the turn went through. Keep the `stop_reason.type` check, and guard against `null` before reading `stop_details.type`.

**Requested tests:**

| `stop_reason.type` | `stop_details` | Expected result |
| --- | --- | --- |
| `"refusal"` | `null` | Refused |
| `"end_turn"` | `type` is `"refusal"` | Refused |
| `"end_turn"` | `null` | Not flagged by the check |